Pushing a fork's commits to a branch inside the main repository makes Claude trust those commits as the maintainer's own, and for that reason maintainers are warned against doing it. The move would be a workaround for the fact that an `@claude` mention on a fork pull request has no effect there. Nothing happens because the Claude job is skipped by `claude.yml`, a workflow in anthropics/claude-code-action, the repository for Claude Code Action, whose CONTRIBUTING.md gives the warning.